**Letting a script fetch data from a public portal**

Every Monday, a hydrologist downloads river gauge files by hand from an agency's website, because the script that Claude wrote for her can't reach the site. She uses Claude Science in Claude, with code running in the virtual machine on her own computer.

Code in that virtual machine can reach another website once the site has been added:

1. Make sure the Claude desktop app is version 19.9903.1 or later, which adding sites requires.
2. Add the agency's site in **Settings > Capabilities**. On Team and Enterprise plans, an Owner adds it in **Organization settings > Capabilities** instead.
3. Start a new chat.

She should list the site itself. In a chat, **Any website** and **All domains** let the virtual machine reach only package sites.